`ChatDeleteResponse` is the object that Anthropic's Compliance API returns when a Claude chat is deleted. Its optional `type` field is a constant string confirming deletion, with the value and default `"claude_chat_deleted"`. Its `claude_chat_id` field is a string holding the ID of the chat that was deleted.

```
type: optional "claude_chat_deleted"
claude_chat_id: string
```